Two data engineers share an office and the same company gateway. One works in Claude Code without trouble, while the other keeps seeing this and has taken to resending messages by hand:

```text
API Error: 400 ... context_management: Extra inputs are not permitted
```

The message means the receiving endpoint refused `context_management`, a beta-only field that Claude Code includes in requests. The stuck engineer turns out to be on a version older than v2.1.304, and before that release Claude Code didn't retry this rejection.

Updating Claude Code to v2.1.304 or later is the fix. From that version on, Claude Code answers this rejection by sending the request once more without the field. If their gateway is dropping the `anthropic-beta` header that enables such fields, whoever runs it should also configure it to forward that header.